**Translating a tool runner example into Rust**

Someone converting a Python or TypeScript Claude agent to Rust will find no matching call for `tool_runner` or `toolRunner`. The ported program has to notice when Claude requests a tool, run that tool, send back the result and keep track of the conversation in its own code. This approach is called the manual loop, and it is required because the beta tool runner is absent from Anthropic's Rust SDK.